**Prompt engineering and prompt evaluation for applications built on the Claude API**

Writing a good prompt is only the beginning of building an application on the Claude API. Reliable AI applications depend on two complementary practices. Prompt engineering supplies techniques for writing better prompts, and prompt evaluation measures how well those prompts actually work.

*Prompt engineering* is the developer's toolkit for crafting effective prompts. Multishot prompting and structuring a prompt with XML tags are two of its techniques, alongside many other best practices. They share a purpose: helping Claude understand exactly what is being asked for and how it should respond.

*Prompt evaluation* takes a different approach. Its subject is the effectiveness of a prompt rather than the way to write one, and it measures that effectiveness through automated testing. Evaluation lets a developer do three things:

- Test Claude's outputs against expected answers.
- Compare different versions of the same prompt.
- Review outputs for errors.

The table places the two practices side by side.

| | Prompt engineering | Prompt evaluation |
|---|---|---|
| Question answered | How can this prompt be written better? | How well does this prompt work? |
| Means | Techniques such as multishot prompting and XML tags | Automated testing |
| Result | A prompt that makes the request and the desired response clear to Claude | A measurement of the prompt's effectiveness |

Consider a developer who reorganizes a summarization prompt with XML tags. The reorganization is prompt engineering. Running the old and new versions through automated tests to compare them is prompt evaluation, and that second step is the one that measures whether the rewrite helped.